**Speeding up evaluation within rate limits**

How fast a Claude classifier can be evaluated depends partly on how many API requests run at the same time, and rate limits bound that number. A developer on a higher usage tier who follows the Claude Cookbook guide "Classification with Claude" (May 19, 2024) can allow more concurrency, after looking up the tier's limits in the rate limits documentation. The starting value is worth checking: the guide's Python code uses 5, although its prose describes a default of 1. The setting to change is `MAXIMUM_CONCURRENT_REQUESTS`, which supplies the default `batch_size` of the guide's scoring function.

```python
MAXIMUM_CONCURRENT_REQUESTS = 5

def evaluate(X, y, classifier, batch_size=MAXIMUM_CONCURRENT_REQUESTS):
    ...
```